A teacher turned software builder has an agent that assembles lesson research over half an hour. After each run she jots notes on what went well and badly, and she would like to stop doing that by hand.

What she needs is an eval. Anthropic's July 22, 2026 article on Outtake's Recon Agent, a cyber investigator built on Claude, describes an eval as a structured, graded, automatable version of the manual reflection a person does on an agent's run. There are two steps. First, codify what good looks like into a repeatable check. Then put an agent in the judge's seat to read the 30-minute transcript and score the run.

The order matters, because the judging agent needs a defined standard to grade against. Outtake took this route after finding that manual review of long transcripts didn't scale. Her existing notes are the starting material.